A machinery manufacturer translates long service manuals with Claude, chapter by chapter. Output often gets cut off, so the pipeline has Resumable Messages turned on and stitches the pieces together. Two oddities show up: one chapter repeats a passage after the backup model took over, and another stopped on a refusal with no backup attempt.

Both come from how Resumable Messages interacts with server-side fallback, the Claude Messages API beta that retries a refused request on another model.

First, with Resumable Messages on, the fallback model starts the interrupted text again. Appending its output to the first model's partial text produces the repeat; the `fallback` block marks where the handover happened.

Second, no fallback runs on a request that resumes after `max_tokens` or after the server timeout. The pipeline must check those resumed requests for a `stop_reason` of `refusal` and handle that outcome itself.